**`stop_reason == "pause_turn"` on the Claude API**

`pause_turn` is the `stop_reason` value that the Claude API returns when it pauses a very long turn server-side. The Claude Cookbook zoom-tool notebook, published November 22, 2025, stated that the Anthropic Python SDK's beta `tool_runner` did not yet resume these turns itself. Calling code therefore needed a loop around the runner that replays the transcript and continues. The check on the runner's final message looks like this:

```python
final = runner.until_done()
if final.stop_reason != "pause_turn":
    break
```

Here `runner` is the object returned by `client.beta.messages.tool_runner(...)`, and the `break` exits the enclosing loop.